Kwame is debugging an MCP client for a library catalogue. A search tool returned a pointer to a scanned pamphlet, his code looked for that pamphlet in the server's list of resources, failed to find it, and threw the result away as invalid.

The pointer was legitimate. In the Model Context Protocol (MCP) schema, version 2026-07-28, it is a `ResourceLink`, marked `type: "resource_link"`: a resource that the server is capable of reading, included in a prompt or a tool call result.

```json
{
  "type": "resource_link",
  "uri": "file:///scans/pamphlet.png",
  "name": "pamphlet.png"
}
```

Resource links returned by tools are not guaranteed to appear in the results of `resources/list` requests. Kwame should remove the cross-check, since absence from that list does not make a link from a tool invalid.